A catering firm's ordering agents have started quoting the wrong delivery cutoff for one supplier. The operations developer suspects that an agent saved a mistaken note at some point. He needs to find where it came from and undo it.

If the agents use memory in Claude Managed Agents, released by Anthropic in public beta, the record exists. All changes to memory are tracked in a detailed audit log, which shows which agent and session a memory came from. That lets him identify the origin of the bad cutoff time. Two remedies are then available. He can roll back to an earlier version, restoring the memory as it stood before the mistake, or he can redact content from history, removing it from the record of past versions. Memories are files that developers can also manage via the API.